**Design note: labels for a duplicate-ticket detector's eval**

**Context.** The app uses the Claude API to decide whether a new bug report duplicates an existing ticket. For many reports the correct reply is that no duplicate exists, which makes this a detection eval in which "none" is a legitimate answer.

**Decision 1: separate labels for a negative and a non-answer.** The label for "no duplicate" applies only when the model actually asserts it. Output that is empty, crashed, truncated or unparseable is "no answer" and never shares that label. If the two were merged, a runner that errored on every report would tie with one that examined each report and found nothing. Classification and retrieval evals that accept "none" need the same split.

**Decision 2: clipped responses remain result rows.** A response cut off at `max_tokens` did produce output, so the runner writes it to `results.jsonl` with its `stop_reason` and with `status: truncated`. Reports count and show these rows but do not average them in as wrong. Under Decision 1, they are not read as "no duplicate" either.

**Decision 3: unscorable attempts stay out of `results.jsonl`.** The team rejected a proposal to write a placeholder row whenever a call fails, for three reasons:

- The placeholder takes the `(case, rep)` slot, which identifies one repetition of one case.
- It blocks resume.
- It scores an infrastructure fault as a failure of the model.

Such attempts are recorded in the `errors.jsonl` sidecar instead.